Turning a brainstormed idea into specs, tests, working code and documentation is the job of a system that Twilio product director Michael Carpenter created using Claude Code. It splits the work among specialized subagents that run as a pipeline, beginning with an architect, continuing through spec, test generation, development and review, and ending with documentation. Anthropic's Q&A with Carpenter describes it as self-learning and gives its name as the Feature Factory.